**Choosing a plugin name that isn't reserved**

Certain names are reserved for Claude Code plugins because they pass as Anthropic's own. A plugin whose `name` falls among them should get a new name describing its function. You find out that a name is affected by running `claude plugin validate`, which prints:

```text
Plugin name "<name>" is reserved: it passes as one of Anthropic's own
```